**Your sign-in has expired** and **Your session has expired** are the two messages that Claude Desktop 2.42304.0 or later can show when a user's Claude sign-in expires in an app managed by the Enterprise Admin Console, Anthropic's hosted console for Claude Desktop 3P configuration. The message comes with a **Sign in again** button. The sign-in expires about once a month.